**Q: I'm new to packaging skills. I zipped one for our bootstrap endpoint, and the Claude for Microsoft 365 add-in logs `no SKILL.md`, though the file is in there. Where does it have to be?**

The add-in looks in two places: at the top of the zip file, or in a single folder that holds everything in the zip file. Move `SKILL.md` to one of those. In the `Bootstrap skill failed to load` warning record, the `reason` value `no SKILL.md` means that the zip's `SKILL.md` is missing or empty, or that the skill file itself is empty, so check for empty files too. A related value, `invalid zip`, means that the file starts like a zip file but the add-in can't read it as one.